**Q: So when Delight.ai talks about memory, do they mean the agent should recognize me and my past issues when I come back?**

That matches how Clara Park, a software engineer on Sendbird's AI/ML team, framed it when Anthropic asked where Delight.ai was heading. She said most agents in the market still start every conversation from zero. In her view, when a customer returns, the agent should already know their history and what has been resolved. Park listed memory as one of the team's next priorities and described its effect as "the shift from a support interaction to a relationship with the brand."